Mixing report APIs or bucket widths spoils a before/after check of Claude API savings. A sound comparison pulls the period before cutover and the period after it from a single API, at a single bucket width, with start and end aligned to bucket boundaries. The window also must not run past data known to be refreshed, so `ending_at` is set no later than an already observed `data_refreshed_at`.